Claude Opus 5.6 comes first in the suggested order for choosing an agent's model, since it is the starting point for most workloads. Cost reduction follows as a second step, with two kinds of experiment: a lower effort level, or a switch to a lower-cost model, namely Claude Sonnet 5.6 or Claude Haiku 5.5. The options are compared by their cost per completed task.